Manually parsing migration guides and chasing every small API change is the work that Resolve AI said its team can skip when a new model comes out. Its engineers can instead go "from model release to implementation in a single guided pass," taking up new model capabilities faster. Resolve AI attributed this to the Claude API skill, which Anthropic publishes under the name claude-api.